**Q: Several developers on my team get policy errors when starting Claude Code cloud sessions, with different wording. Do they all mean we're blocked?**

No, they cover two situations. An organization's policy can turn off Claude Code cloud sessions, and that actual denial reads `Cloud sessions are disabled by your organization's policy`.

The other messages mean Claude Code couldn't check the policy:

- `Couldn't verify your organization's policy for cloud sessions` appears when verification fails.
- `Cloud sessions aren't available:` is followed by the reason the organization's policy couldn't be loaded, so read the text after the colon.

These two don't say that the policy forbids cloud sessions. A policy denial that names a credential can also end with `Cloud sessions use your claude.ai login`.